Elena runs an after-school tutoring nonprofit, and a volunteer developer has offered to build a homework helper on Claude for her teenage students. Before agreeing, she wants to read what Anthropic says about young people and its models.

Anthropic publishes guidance on protecting minors in the Safeguards collection of the Claude Help Center, in four articles. For Elena as the organization's head, the closest match is "Responsible Use of Anthropic's Models: Guidelines for Organizations Serving Minors". Her volunteer should open "Child safety guidance for developers". Two more articles round out the topic: "CSAM Detection and Reporting", where CSAM stands for child sexual abuse material, and "Age assurance on Claude".

She can find all four by opening https://support.claude.com/en/collections/4078535-safeguards and looking for those titles.